**Code review: a Python manual tool loop for the Claude API**

The Python fragment below handles user-defined tools, meaning tools that the application executes itself when Claude's response contains `tool_use` blocks. Here `tool_calls` holds those blocks, and `run_tool` and `send_results` are the application's own helpers. `send_results` wraps its argument as `tool_result` content in one `user` message and makes the next API request.

```python
for call in tool_calls:
    try:
        output = run_tool(call)
    except Exception:
        continue
    send_results([output])
```

**Comment 1: results are sent one at a time.** One response from Claude may ask for several tools. All of those calls should be handled before the conversation continues, and their results belong together in a single `user` message. Collect the outcomes in a list and call `send_results` once, after the loop.

**Comment 2: failures disappear.** The `continue` drops a failed call, so Claude never learns what happened. The contract for a `tool_use` block is to execute the tool with the given input, send back a `tool_result`, and continue. A failed execution still gets a result: mark it with `"is_error": true` and put an informative error message in it. That message is what Claude works from when it acknowledges the failure and tries another approach or asks for clarification.

**Comment 3: slow calls.** If this loop later adopts async tools, the single-message rule still applies. A slow call is represented in that `user` message by a running result, and its actual outcome is delivered in a later message.